In the weeks before June 15, 2026, the administrator of a university lab's Claude Team account started drafting a rollout checklist. She had heard that scripted Claude use was moving to its own monthly allowance and assumed she had to switch it on for each researcher.

The checklist was unnecessary. The allowance was the monthly Agent SDK credit for Claude Agent SDK and `claude -p` usage, and Team and Enterprise admins needed to take no immediate action for its rollout. Eligible users were to receive an email before June 15, 2026 with details and instructions for claiming the credit. Each eligible user claims their own credit through their Claude account, once. Members on Standard seats of seat-based Enterprise plans aren't eligible to claim it.